The Benchling connector for Claude, which gives access to Benchling's scientific AI for research, provides three tools. Its Claude marketplace listing names them as follows:

```
benchling_agent
benchling_task_status
benchling_agent_edit_entry
```

These three names make up the full list under the listing's Tools heading, and they appear there in this order.